**Q: My template's tabs are called P&L, CFS, Drivers and Audit. What would the 3-statement-model skill expect to find in each?**

All four names appear in the list of common tab names in Anthropic's 3-statement-model skill (repository anthropics/financial-services). For the main statements and controls, the mapping is:

| Common tab names | Contents |
|---|---|
| IS, P&L, Income Statement | Income Statement |
| BS, Balance Sheet | Balance Sheet |
| CF, CFS, Cash Flow | Cash Flow Statement |
| Assumptions, Inputs, Drivers | Driver assumptions and inputs |
| Checks, Audit, Validation | Error-checking dashboard |

So P&L typically holds the Income Statement, CFS the Cash Flow Statement, Drivers the assumptions, and Audit the error-checking dashboard. Naming conventions vary, so the skill has Claude review all tabs before populating.